# Troubleshooting: a Claude Managed Agents sandbox won't start on AKS

**Symptom.** On a self-hosted Claude Managed Agents install on Azure Kubernetes Service, with `egress.mode` set to `closed` or `gateway`, the `worker` container of a sandbox pod logs `refusing to start: this pod can still reach` followed by `169.254.10.10` or `169.254.10.11`.

**Likely cause.** Those addresses belong to LocalDNS, a DNS proxy on each node that AKS might enable without being asked. In these two modes, a sandbox's startup check fails if the proxy is reachable.

**Rule out the prerequisites.** Both modes on AKS need the `cilium` engine, named in `aks.networkPolicy`, and extra setup from the release archive's documentation. Clusters using `calico` or `azure` should keep `egress.mode: publicInternet`. The sandbox pool must have Pod Sandboxing, the label `cma.anthropic.com/sandbox-node=true` and the taint `cma.anthropic.com/sandbox-node=true:NoSchedule`.

**Fix.** Save Microsoft's LocalDNS configuration template as `localdns.json` and change its top-level `mode` to `Disabled`. If the test in the archive's documentation shows LocalDNS on, update the pool:

```bash
az aks nodepool update --resource-group my-group --cluster-name my-cluster --name mypool \
  --localdns-config ./localdns.json
```

The update reimages the nodes. Commands in progress stop, while `/workspace` files survive. Every pool that can host sandboxes or the egress gateway needs LocalDNS off. A new pool takes the same `--localdns-config ./localdns.json` option on `az aks nodepool add`.

**Catch it before an upgrade.** From a running sandbox pod in which no session has run a command, probe each address and port that your mode checks, here port 53:

```bash
kubectl -n cma exec <pod-name> -c worker -- nc -z -w 3 <address> <port> && echo reachable
```

Seeing `reachable` predicts a failed startup check. A blocked address produces only an exit code report from `kubectl`. If the error concerns the pod or `nc`, nothing was tested.